**Does shutting down require one more request to Claude?**

It does not. An application that is shutting down with an async tool call still running can close the call by updating its `messages` alone, and Claude sees the change whenever that conversation is next sent to the Claude API. The case differs when a user cancels one job and keeps chatting, because the closing block then travels in the next request. In both cases the block that ends the call is a `failed` result.